**Q: I'm new to this. Could someone show me a working curl command to fetch my organization's Claude activity summaries?**

This request calls the Claude API's Get Activity Summaries endpoint for days starting September 1, 2026:

```bash
curl -G https://api.anthropic.com/v1/organizations/analytics/summaries \
    -H 'anthropic-version: 2026-10-21' \
    -H "Authorization: Bearer $ANTHROPIC_API_KEY" \
    -d 'starting_date=2026-09-01'
```

The key in `$ANTHROPIC_API_KEY` goes in the `Authorization` header as a bearer token and must have the `read:analytics` scope. Your organization must be on a Claude Enterprise plan. The `anthropic-version` header is optional for this endpoint. Because the command sets no `ending_date`, the last entry covers the most recent available day.